The facilities analyst at a university wants a day-by-day picture of video meeting activity for January 2024. Zoom's daily usage report supplies it, and the Zoom plugin's usage-reporting guide in Anthropic's knowledge-work-plugins repository shows the call. It is a GET request to `https://api.zoom.us/v2/report/daily`, and two query parameters, `year` and `month`, select the period:

```bash
curl -X GET "https://api.zoom.us/v2/report/daily?year=2024&month=1" \
  -H "Authorization: Bearer {accessToken}"
```

According to the guide, the response contains `dates[]`, `total_meeting_minutes`, `total_meetings` and `total_participants`. The `dates` array holds the daily entries she wants for her chart, and the three `total_` fields give her overall figures for minutes, meetings and participants. The request needs an admin or owner account and the `report:read` scope.